**Q: I'm hooking Salesforce up to Claude Tag, and it wants a signed JWT traded for an access token. Which credential type is that, and what kind of key does it take?**

Choose **OAuth 2.0 JWT bearer** on the custom connector form. This Claude Tag credential type serves APIs that exchange a JWT (JSON Web Token) signed with your private key for an access token, and the Salesforce guide is a worked example of it.

The **Private key (PEM)** field expects an RSA private key, PEM-encoded, with no passphrase. A key in that format begins with one of these lines:

```
---BEGIN PRIVATE KEY---
---BEGIN RSA PRIVATE KEY---
```